**Test results for the small-tool-output instruction**

The system prompt passage that begins "Keep each tool output small" tells Claude Opus 5.6 to search narrowly and print only what it needs. Anthropic tested it and found both a gain and a loss. Needless research fell, and cost dropped by 10–33 percent on document and research tasks. Scores on web research and workflow evaluations slipped slightly. Check quality on your own tasks before keeping it, and note that the passage isn't recommended for coding.